A desktop engineer at an architecture practice wants to let Claude look up supplier web pages. On his own test laptop he sets the right key, restarts Claude Desktop on third-party (3P), and still sees no pane for websites in his tasks. The practice's devices get their configuration from a bootstrap server.

The key is `builtinBrowserEnabled`, which turns on the built-in browser, the **Browser** pane in tasks and Code sessions. He set it in the wrong place. When devices use a bootstrap server, a value set only on the device leaves the built-in browser off. The fix is to set `builtinBrowserEnabled` to `true` in the configuration that the server returns. The built-in browser is off by default, and it turns on after Claude Desktop restarts, so he restarts the app once the server's configuration includes the key.